**Writing an error message for an API outage**

When the booking API behind a room booking server goes down, no change that Claude makes to the call will get `find_available_rooms` working, and the staff member who asked has no fix either. The useful step left is to inform the person, so the tool should supply the words: "The booking API isn't responding. Tell the staff member to try again later." Such a message suits the category of MCP (Model Context Protocol) tool failures that neither Claude nor the person can fix.